# How to create a Grafana alert rule that people can still edit in the UI

These steps follow the Grafana HTTP API reference in the grafana-api skill, part of the grafana plugin in anthropics/claude-tag-plugins. They use Grafana's provisioning API, which offers full create, read, update and delete (CRUD) on Grafana-managed alert rule definitions. It does not report live alert state.

1. **See what exists.** `GET /api/v1/provisioning/alert-rules` lists every rule, and `GET /api/v1/provisioning/alert-rules/{uid}` returns one.

2. **Assemble the body.** A new rule has these fields: `title`, `folderUID`, `ruleGroup`, `condition`, `data`, `noDataState`, `execErrState`, `for`, `keepFiringFor`, `labels` and `annotations`. The `data` field is an array whose entries each hold `refId`, `relativeTimeRange`, `datasourceUid` and `model`.

3. **Send it with the provenance header.** Grafana flags anything made through the provisioning API as provisioned, and its UI refuses to edit such resources. Adding `X-Disable-Provenance: true` to the POST or PUT leaves the result editable by humans.

```
POST ${GRAFANA_URL}/api/v1/provisioning/alert-rules
Authorization: Bearer ${GRAFANA_TOKEN}
Content-Type: application/json
X-Disable-Provenance: true
```

4. **Change or remove it later.** `PUT` on `/api/v1/provisioning/alert-rules/{uid}` updates the rule, and `DELETE` on the same path removes it.

5. **Work at group level when needed.** The rules in a rule group share one interval. `GET` and `PUT` on `/api/v1/provisioning/folder/{folderUid}/rule-groups/{group}` read and write the group as a whole.

6. **Export the rules.** `GET /api/v1/provisioning/alert-rules/export` produces YAML or HCL, and the parameter `format=yaml` selects YAML.